Calls to the Claude Tag API, whose endpoints read and change Claude Tag settings on Slack channels and workspaces, needed a specific credential when the beta opened on October 23, 2026. It had to be an Admin API key, created in claude.ai by the organization's primary owner, with one of these scopes:

```
read:claude_tag
write:claude_tag
```

Only Claude Enterprise organizations could use the API. Claude Platform (Claude Console) organizations had no access to it.